**Q: How do I turn thinking off in Claude Code for a model that thinks by default?**

Since Claude Code 2.1.166, three controls disable thinking on models that think by default via the Claude API. You can set an environment variable:

```bash
MAX_THINKING_TOKENS=0
```

You can pass a flag instead:

```bash
claude --thinking disabled
```

The third option is the per-model thinking toggle. One condition limits the change: it covers access through the Claude API. Third-party providers, which the changelog calls "3P providers", were left unchanged in 2.1.166, so that release did not alter how these controls behave when you use one of them.